Reviewing a LinkedIn carousel, a Twitter thread, an email sequence and more is easier when they sit side by side. On Claude.ai, a person repurposing content gets that combined view by asking Claude to build an interactive artifact before anything else. A prompt might read: "Create a beautiful interactive artifact first so I can review everything in one place. Match the design style that I included in the attached screenshots. Also, provide individual files for each format." The result is one showcase plus separate files ready for edits.